# Troubleshooting: a Ruby stream prints type names instead of Claude's words

**What you see.** A program using the Anthropic Ruby SDK streams a response from `claude-opus-5-6`. The terminal fills with short labels, and the reply itself never appears.

```ruby
anthropic = Anthropic::Client.new
stream = anthropic.messages.stream(
  max_tokens: 1024,
  messages: [{role: "user", content: "Name three rivers."}],
  model: Anthropic::Model::CLAUDE_OPUS_5_6
)

stream.each { |message| puts(message.type) }
```

**Why it happens.** Nothing has failed. `anthropic.messages.stream` delivers the response through Server-Sent Events (SSE), and `stream.each` iterates over the streamed items. This block asks each item for its `type`, so types are what it prints.

**Fix for live text.** Replace the last line with the text helper, which yields only the generated text:

```ruby
stream.text.each { |text| print(text) }
```

The object that `anthropic.messages.stream(...)` returns also offers helpers for accumulation and SDK-specific events.

**Fix when streaming isn't needed.** Send the same three arguments to `anthropic.messages.create` and read the finished message. Its output is held in `message.content` as blocks, and the text of a block is read once its type is confirmed to be `:text`:

```ruby
message = anthropic.messages.create(
  max_tokens: 1024,
  messages: [{role: "user", content: "Name three rivers."}],
  model: :"claude-opus-5-6"
)

message.content.each do |block|
  puts block.text if block.type == :text
end
```

The `model` argument is written as a constant in the first listing and as a symbol in the last. The SDK accepts either form.